A team lead has shell scripts that guard tool calls in Claude Code, and she is moving the logic into a Python app built on the Claude Agent SDK. She expects to learn a new response format.

She doesn't need one. SDK callback hooks, the functions that run on agent events, use the same JSON output format as Claude Code shell command hooks. A callback controls the current operation through `hookSpecificOutput`, and the fields inside it depend on the event type. `PreToolUse` takes fields such as `permissionDecision`, while `PostToolUse` takes fields such as `additionalContext`. A `PreToolUse` denial looks like this:

```python
async def deny_call(input_data, tool_use_id, context):
    return {
        "hookSpecificOutput": {
            "hookEventName": input_data["hook_event_name"],
            "permissionDecision": "deny",
            "permissionDecisionReason": "Not allowed in this project",
        }
    }
```

When she ports each script, she picks the `hookSpecificOutput` fields that belong to the event it handles.